**`@anthropic-ai/sdk` 1.0.0: restoring `X-Api-Key`**

`@anthropic-ai/sdk` 1.0.0, the TypeScript SDK for Claude API version `2026-10-21`, sends `apiKey` as `Authorization: Bearer <key>`. To keep the key in `X-Api-Key` for a proxy or gateway, set that header yourself and null out the other one:

```typescript
const client = new Anthropic({
  apiKey,
  defaultHeaders: { "X-Api-Key": apiKey, Authorization: null }
});
```

`Authorization: null` prevents the key from being sent there as well. One exception applies: the environment work poller and worker are given their own key, so their requests leave out `X-Api-Key` and `Authorization` default headers.